**Watching hooks start, progress and respond in the TypeScript Agent SDK**

An application that iterates over `query()` messages in the TypeScript Agent SDK always receives lifecycle events for `SessionStart` and `Setup` hooks, with nothing to configure. Lifecycle events for other hooks have to be requested, because the controlling option is `false` by default. Once requested, they appear as `SDKHookStartedMessage`, `SDKHookProgressMessage`, and `SDKHookResponseMessage` alongside the rest of the stream. The option that requests them is the boolean `includeHookEvents`.

```typescript
const options = { includeHookEvents: true }; // default: false
```